No separate tool to switch to, no new app to learn and no training: these are the claims that one Claude marketplace listing makes for a task app built around Slack. In the listing's description, creating a task, assigning it and tracking it all take place within Slack conversations. The plugin described this way is Chaser, which is aimed at teams already working in Slack.